`registration_pending` is a Claude Plugins API `error_code`, returned with `503`. It means that the uploaded files were stored, but the server did not finish registering the new version's skills with claude.ai, the step that makes them usable by members. Only an upload to a plugin that is not pinned to a chosen served version can return it. Uploading the same files again reruns the registration. It also stores one more identical version, normally served at once, so members can lose the plugin.